**Does an empty `apiKey` make the PHP client fall back to the environment?**

*My config loader returns `''` for missing settings. I assumed Anthropic's PHP SDK treats that as "no key given" and picks up `ANTHROPIC_API_KEY`.*

That assumption is wrong for the PHP SDK release that uses Claude API version `2026-10-21`. `Anthropic\Client` regards a credential argument as absent only when it is `null`. An empty string is a passed value, so this client sends no credential at all:

```php
$client = new Client(apiKey: '');
```

To get the environment lookup, leave the argument out or convert the blank setting to `null` first:

```php
$client = new Client(apiKey: $key === '' ? null : $key);
```

With `null` there and no other credential passed, the client searches the environment, starting with `ANTHROPIC_API_KEY`.